**Q: I'd like to chart our organization's usage and cost over time, and I keep seeing several similar analytics methods in the Anthropic Python SDK. Which ones come back as time buckets?**

The two whose item types are time buckets are `usage_report` and `cost_report`, both beta methods. `client.beta.organization.analytics.usage_report.list(**params)` issues GET /v1/organizations/analytics/usage_report and returns `SyncReportPageCursor[BetaAnalyticsUsageReportTimeBucket]`. `client.beta.organization.analytics.cost_report.list(**params)` issues GET /v1/organizations/analytics/cost_report and returns `SyncReportPageCursor[BetaAnalyticsCostReportTimeBucket]`.

The similar names return other types. Plain `usage` and `cost` give `BetaAnalyticsUsageItem` and `BetaAnalyticsCostItem`, while `user_usage_report` and `user_cost_report` give `BetaAnalyticsUsageUsersItem` and `BetaAnalyticsCostUsersItem`.